The competitive-brief skill, which ships in Anthropic's product-management plugin, advises checking each market trend against your own customer data: are your customers asking for it or experiencing the change? It also advises wariness toward "trend of the year" hype cycles. Its reasoning is that many trends that dominate industry conversation do not materially affect your customers for years.